**Troubleshooting: cache diagnostics returns `previous_message_not_found`**

*Symptom.* A Messages API request to Claude includes `diagnostics` with a `previous_message_id`, and the response's `diagnostics.cache_miss_reason.type` is `previous_message_not_found`.

*What it means.* Cache diagnostics compares a request against a stored fingerprint of an earlier request, looked up by that earlier response's `id`. This result says that no such fingerprint was found, so no comparison took place. It is not evidence that your prompt changed, and you cannot pair it with `usage.cache_read_input_tokens` to draw the usual conclusions about a hit or a miss.

*Check 1: did the earlier request opt in?* A fingerprint is saved only when a request carries the `diagnostics` object. If the previous turn left it out, there is nothing stored under its `id`. Send the object on every turn.

*Check 2: how long ago was it sent?* Fingerprints are short-lived. An `id` from a request made too far in the past no longer resolves, so compare requests that follow each other closely.

*Check 3: did both requests run in one workspace?* The earlier request has to belong to the same organization and the same workspace as the current one. The way to confirm this varies by platform:

- On the Claude API, look at the `anthropic-workspace-id` header on each of the two responses and see whether the values match.
- On Claude Models on Google Cloud (Anthropic managed), read the workspace ID out of each of the two request URLs and compare them.

Once all three checks pass, run two consecutive turns again, passing the first response's `id` into the second request, and read the new result.